Scoring criteria belong in a pipeline review prompt for Claude Cowork, stated explicitly. Naming them, for example stage hygiene, whether a deal has a real next step, and its age in stage (how long it has sat in its current stage), hands Cowork the rubric the manager uses. The resulting score means something in the pipeline meeting instead of being a generic health number.